Tool calls to an MCP server through an MCP tunnel in Claude Enterprise may last up to 240 seconds, which is the ceiling set by the size and timeout limits for connectors. Any call still in progress can fail if the tunnel client's connections close, and those closures are routine and can come at any hour. Nothing resends the call for you: the member or Claude must send it a second time. Because a longer call is exposed to more of this risk, long-running tools should be built so that calling them more than once is safe.